A nurse who has moved into a quality-improvement role wants to learn statistics. She worries that any recommendation will be pitched at mathematicians, or else repeat the little she remembers from school.

The Learn with Coursera plugin, listed in the Claude plugin marketplace, addresses this in its opening diagnosis step by asking three quick questions before it searches Coursera's catalog. The first asks about the topic and how it applies to the user's role, where she can explain her quality-improvement work. The second asks for her familiarity level, on a range that runs from "brand new" to "solid, want more." The third asks which learning format she prefers.

Those answers tell the plugin her topic, current skill level and preferred way to learn, and it then searches for matching content. The search requires the Coursera connector to be enabled.